"It's capped at thirty seconds," says the comment above `httpx.Timeout(30)` in a Python script that collects results from a price-comparison agent. The script has now been hanging for an hour.

When Claude Managed Agents events are received over raw HTTP, `httpx.Timeout(n)` and the `requests` form `timeout=(c, r)` are per-chunk read timeouts. They reset with every byte, so they aren't wall-clock caps, and a connection that keeps trickling data can block indefinitely.

A hard deadline on raw-HTTP polling has to be kept at the loop level. Record a deadline once, before the loop, and check it on each pass:

```python
import time

deadline = time.monotonic() + 30

def check_deadline():
    if time.monotonic() > deadline:
        raise TimeoutError("deadline passed")
```

Where possible, use the SDK's `sessions.events.stream()` or `sessions.events.list()` in place of hand-rolled HTTP.